**Keeping subagent use consistent across a team**

A team using Claude Code may want the same delegation behavior in every session, whoever is at the keyboard, without relying on each person to request it. Defining custom subagents settles only one question: which specialists exist. The separate question of when Claude should call on them needs a policy that Claude sees each time a conversation begins. That policy goes in CLAUDE.md, the file Claude loads at the opening of every conversation.